Long tool-driving sessions, outgoing job scripts and large incoming result tables are easier for a program reviewer to understand when the declared use case explains their origin. Stating the location of the compute (own cloud tenant or on premises) and noting that GPU work runs there as batch jobs supplies that explanation. A contract research organisation handling expression and assays can be mentioned, unnamed, in the paragraph about results. Both recommendations come from the Binder Gauntlet guide in Anthropic's anthropics/life-sciences repository.